To hand Claude Code a task from the shell and get the terminal back, launch the session straight into the background. Agent view (`claude agents`, in research preview) attaches to an interactive session, which `--print` never starts, so adding `-p` or `--print` to such a launch is refused before any session exists. The prompt is written as a plain positional argument instead:

```bash
claude --background "investigate the flaky SettingsChangeDetector test"
```

The flag that does this is `--background`, and its short form is `--bg`.